**Won't Claude pause until my approval tool returns?**

*I've built on the Messages API for a while, and Claude got no results from a turn until the slowest call returned. I assume a `claude-opus-5-6` agent with async tools can't reach the payment step before approval either.*

What you remember describes tool use without async tools. Once you answer the approval call with a `tool_result` whose `status` is `"running"`, Claude keeps working while that call runs, which is how the feature is designed rather than a trait of one model version. It can therefore call a risky tool, such as a deploy, refund or payment, before the approval or check has passed. Put the requirement in your own code, so that an early payment call is refused.